**Continuing agent work on a different host**

CI workers, ephemeral containers and serverless deployments may run a follow-up request on a machine other than the one that started the conversation. A session ID alone is not enough there, because the Claude Agent SDK keeps each session file on the machine that created it. Three approaches handle this. Moving the session file or passing a session store allows the session to be resumed elsewhere, and feeding the needed results into a fresh session avoids resuming altogether.